When several PDFs are each processed by a separate model call, every result needs to stay linked to the file it came from. One Python approach returns the file path alongside the model's text as a two-item tuple:

```python
return "".join(block.text for block in response.content if block.type == "text"), pdf_path
```

That line ends `extract_info(pdf_path, haiku_prompt)` in "Using Haiku as a sub-agent", a Claude Cookbook recipe from March 13, 2024. Before returning, the function calls `pdf_to_base64_pngs(pdf_path)` to turn the document into base64 PNG page images and submits those images and the prompt to Claude Haiku 5.5 through the Claude API, producing `response`.